Model selection criteria for Claude come down to three factors, and each one is a question about the application. Capabilities asks which features and capabilities the application needs. Speed asks how quickly the model has to respond inside that application. Cost asks what the budget is, and the budget covers development as well as production usage. These factors are weighed before a Claude model is chosen on Claude Platform, because the choice means balancing all three.